**Calling Claude Models on Google Cloud (Anthropic managed) over raw HTTP, no SDK. Where does the token come from, and can I save it in a config file?**

The token is a Google access token from Application Default Credentials (ADC), Google's mechanism for finding the caller's credentials. On a machine that has the gcloud CLI, this command prints one:

```bash
gcloud auth application-default print-access-token
```

Send the printed value in an `Authorization: Bearer` header, and leave out `x-api-key`.

Saving it is the wrong approach. These access tokens are short-lived, so generate a fresh one whenever you need it and don't store it. For local development, `gcloud auth application-default login` sets up ADC, and the same print command doubles as a check that ADC is working.